At a retirement community's weekly technology hour, a former accountant raises a question the volunteer host cannot answer. He wants to know where Claude's abilities come from, and what the process of teaching it is even called.

The host can start with two terms. Claude is a large language model (LLM), and large language models like Claude learn through pre-training and fine-tuning. Those are the two processes to name when someone asks how these systems learn. Vast training datasets are also among the things that made such models possible, along with powerful computing and algorithmic breakthroughs like the transformer architecture.

For the following week's session, the host could show the video from "Generative AI fundamentals," a lesson in Claude Academy's AI Fluency Framework Foundations course, which explains how these systems learn through pre-training and fine-tuning.